# Design note: what `response_inclusion` removes from Claude web fetch responses

**Context.** Our agent calls the Claude Messages API with the web fetch tool and dynamic filtering, in which Claude runs code to filter fetched pages before they enter context. Dynamic filtering is available with Claude 4.6 and later models and Claude Mythos Preview. The agent never inspects raw page content.

**Decision.** We set `response_inclusion`, a parameter that exists from `web_fetch_20260318` onward, away from its `"full"` default:

```json
{
  "tools": [
    {
      "type": "web_fetch_20260318",
      "name": "web_fetch",
      "response_inclusion": "excluded"
    }
  ]
}
```

**What goes away.** The setting concerns fetch results consumed by a code execution call that completed within the same response. For these, each nested pair of `server_tool_use` block and result block is dropped entirely.

**What still arrives.** Two kinds of result are always returned in full, whatever the setting: those from direct calls to web fetch, and those from code execution calls that paused before completing. The API keeps them so that we can send them back in the next request. Our parser therefore has to keep handling `server_tool_use` blocks named `web_fetch` and their `web_fetch_tool_result` partners.

**Token impact.** None is expected. The code's output is what Claude reads, so omitting the nested blocks from the response leaves token usage as it was.

**Counting fetches.** With some block pairs absent, tallying blocks would miss fetches. The response reports the number of web fetches at `usage.server_tool_use.web_fetch_requests`, beside `input_tokens` and `output_tokens`.

**Platform limit.** Microsoft Foundry deployments hosted on Azure offer only `web_fetch_20250910`, so this design does not carry over to them.